**Q: MCP webhook events can show up out of order. If I save the cursor from a later event first, don't I skip the earlier ones when I resubscribe?**

You don't, because the cursor isn't the event's own position. In SEP-3415, the MCP Events Extension (created 2026-10-05, Final), the `cursor` in a webhook body is a safe-to-persist watermark: every event at or before that position has either been acknowledged by your endpoint or abandoned by the server.

The client's rule is simple. Persist every cursor you receive, and when you refresh the subscription through `events/subscribe`, supply the most recently received value, which is always safe. Out-of-order arrival can't lead you to store an unsafe cursor. Note that "abandoned" is part of the definition, so the watermark also covers events whose retries the server exhausted.